**Page numbers versus content block indices in Claude citations**

Page numbers locate citations to PDF documents in the Claude API, and they are the only citation location counted from 1. Content block indices locate citations to custom content documents. They count from 0 and refer to positions in the `content` list provided in that document. Both kinds of range have an exclusive end. A page range of 2 to 4 covers pages 2 and 3, and a block range of 0 to 2 covers the first and second blocks.